**Now that we subscribe to Anthropic's `external_storage` webhooks, can we retire our own bucket monitoring?**

Keep it. The customer-owned storage events (organization webhooks, beta on the Claude API) come from a check that runs once a day, and they shouldn't be your only signal of a failure.

Suppose writes start failing at noon and work again by evening, between two checks. You might get neither `external_storage.failed` nor `external_storage.recovered`, and the bucket's `status.healthy` field in the Admin API stays unchanged.

Two habits cover the gaps. Watch for objects arriving in the bucket while you send requests. Also catch up on missed events at a regular interval, such as once a day: confirm that your endpoint's `state` is `enabled`, then list your buckets and look at each one the daily check covers.